`--bare` is a flag for the `claude` command, and starting Claude Code in the terminal with it leaves out the hooks that an organization delivers from the Enterprise Admin Console. Signing out has the same effect. An administrator stops both by requiring the sign-in with managed settings. Claude Code then refuses `claude --bare`, and it refuses a session on a cloud provider or a gateway when the developer isn't signed in.